# How to get schema-valid JSON from Claude Fable 5.2

A familiar extraction pattern defines one tool and forces the model to call it. Claude Fable 5.2 refuses that pattern in the Messages API: a `tool_choice` of `{"type": "any"}` or `{"type": "tool", "name": "..."}` is answered with a 400 `invalid_request_error`. These steps replace it.

**1. Return the tool choice to `auto`.**

```json
{
  "model": "claude-fable-5-2",
  "tool_choice": {"type": "auto"},
  "thinking": {"type": "adaptive"}
}
```

**2. Pick a structured outputs feature.** Either turn on strict tool use by setting `strict: true`, or use JSON outputs. Both give you schema-valid JSON.

**3. Check your organization's encryption setup.** Where customer-managed encryption keys are in use, Claude Fable 5.2 and Claude Mythos 5.2 have no structured outputs, meaning neither strict tool use nor JSON outputs. Omit `strict` in that case, and have your own code validate the tool input.

**4. Clean up the `thinking` field.** Extraction code sometimes switches thinking off or caps it. Claude Fable 5.2 runs adaptive thinking on every request, so `{"type": "disabled"}` produces a 400 error, as does `{"type": "enabled"}` with `budget_tokens`. Send the adaptive value shown above or drop the field, and set thinking depth through effort.

**Which steps apply to you** depends on the model that your code was written for:

| Previous model | Forced tool use rule | Always-on thinking rule |
| --- | --- | --- |
| Claude Fable 5.1, Claude Mythos 5.1, Claude Opus 5.6, Claude Opus 5.5 | No change | No change |
| Claude Fable 5, Claude Mythos 5 | Breaking | No change |
| Claude Opus 5 or an earlier Claude Opus model | Breaking | Breaking |